Claude Opus is the model family to choose when intelligence is the top priority. It suits complex tasks that require strong reasoning capabilities. Selecting Opus over Claude Sonnet or Claude Haiku means choosing quality over speed and cost, because Opus has moderate latency and a higher price in exchange for the highest intelligence in the Claude lineup.